**Q: We haven't connected anything yet, and honestly nobody's even told it where our CSV exports land. What does Claude for Manufacturing do in that state?**

Its degradation map, the table of what skills do when configuration is missing, covers each piece. When connectors are not live, every skill runs its file-only path and names which sources were file-sourced. Systems whose connector options were never reviewed stay on exports and appear on the gaps list as "connector options not reviewed".

With no export folder path, `data-consolidate` and `daily-production-report` ask once per run, and they produce an export request specification if none exists. Without an export file inventory, those two skills identify files by header signature and ask the user to confirm each file.